Leaving memory on in Claude does not by itself produce a summary of your usage. Nothing is created until you visit the page, so a person who never goes there never has one generated. The visit that triggers it is selecting "View" under **Reflect** in **Settings > Wellbeing** (in the older Settings layout, opening **Settings > Reflect**). What Claude then generates is the monthly recap, offered on Free, Pro, Max and Ultra plans.